A homework help service is designing a table of learners whose user profiles Anthropic has restricted or banned. The plan adds a row when a notice says an action started and removes it when a notice says it ended. A reviewer asks whether every row eventually gets removed.

One path leaves a row behind. Organization webhooks (beta, Claude API) define two triggers:

- `user_profile.enforcement_action_opened`: Anthropic opens an enforcement action, such as a restriction or ban, on a user profile.
- `user_profile.enforcement_action_resolved`: the action ends, either because Anthropic resolves it or because its `expires_at` time passes.

Deleting a profile ends its open actions without any resolved event, so the service should clear those rows in its own deletion code. Delivery of these two events isn't live and Anthropic doesn't send them, though the handler can be built in advance.